**Four measurement mistakes in Claude latency work**

**Optimizing first output in an app that doesn't stream.** Time to first output (TTFT) measures how long it takes for the first text or tool call to appear. In an application that doesn't stream Claude's responses, the figure means little, and that stays true until the application starts streaming. A team may still choose the metric, as long as its report says what the number can't show.

**Quoting p99 from a small sample.** p99 describes the slowest 1 in 100 requests and needs many tasks before it is reliable. Computed from a few dozen tasks, it is a hint and should be reported as one.

**Timing a deadline job at the wrong concurrency.** Consider a job that tags a product catalog with Claude and has to be done before the store opens. For a job with a finish time, the wait that usually matters is the wall-clock time of the entire job, at the concurrency that production uses. The time of individual requests sent one by one is a different measurement.

**Treating "no extra cost" as a ban on paid levers.** The limit covers total cost per task, not each change separately. A lever that adds cost may be tried alongside savings that could bring the total back to today's level or lower, with a smaller model and fewer output tokens as examples. The opposite error is to accept the pairing on paper. It counts only when the measured total stays within the limit and quality holds. Otherwise the lever is described along with its price.